**Admin here. Where do I pick the model Claude uses in Slack?**

Use Claude Tag's **Model** setting, which decides the model that new channel sessions start on within a scope. A scope is a channel, a workspace, or the whole organization, and the location depends on which one you mean.

For the organization as a whole, go to `claude.ai/admin-settings/claude-tag` and find the **Model** row on that main page.

For one workspace or one channel, open the **Channels** tab under **Claude's access**, go to that scope's page, and set the model on its **General** tab.